New hires at a game studio keep asking where the engine handles things like collision checks, and text matching on function names rarely finds the answer. A tools programmer wants them to describe behavior in plain words and land on the right function.

That is code retrieval with embeddings, numerical representations that measure semantic similarity. Since Anthropic doesn't supply an embedding model, a provider such as Voyage AI by MongoDB is needed. Its latest-generation text embedding model `voyage-code-4` is optimized for code retrieval and for agentic coding applications, so it also fits if the studio later gives a coding agent the same index.

The model has a 32,000-token context length. Its embedding dimension defaults to 1024, with 256, 512, and 2048 as alternatives. `voyage-code-3` is the previous generation. In Python with the `voyageai` package:

```python
import voyageai

vo = voyageai.Client()
result = vo.embed(["def check_collision(a, b): ..."], model="voyage-code-4", input_type="document")
```